A Claude user who wants Rystad Energy documents on a topic can have them located by query, and can narrow the search with date filters or leave those filters off. What comes back is the key content and the metadata of the relevant documents. This search of Rystad's analytics library is a function of the Ask Analytics connector.